`inferenceBedrockBaseUrl`, `inferenceBedrockSsoStartUrl`, `inferenceBedrockSsoRegion` and `inferenceBedrockSsoAccountId` are consent-required keys in Claude Desktop on 3P (third-party inference) with Amazon Bedrock. A value that a bootstrap server delivers for one of them applies only after the user approves it, unless machine-scoped device management set that server's address. The `trustBootstrapDelivery` key overrides this default. No approval is needed for a value set in an MDM profile, the local configuration file or the Enterprise Admin Console.